**Q: My write-up of our Claude eval has a pass-rate chart and a footnote saying the winner is "somewhat pricier and slower." Enough?**

No, the footnote only implies the trade-off, and the report should show it. For every variant, list cost and latency right beside quality, and lead with absolute numbers: the actual cost and the actual latency of each variant. A reader can then see the quality-vs-cost and quality-vs-latency trade-offs directly and judge whether the higher pass rate is worth what it costs. One row per variant with quality, cost and latency side by side does the job. Any relative comparison can follow once the absolute figures are on the page.